A manufacturer's maintenance portal is a C# application. Technicians type rough repair notes, and the developer wants Claude to turn them into tidy work orders, with the cost landing on the company's Google Cloud Marketplace billing.

That billing comes with Claude Models on Google Cloud (Anthropic managed), the Anthropic-operated Claude API reached through a Google Cloud project. Its C# client lives in the `Anthropic.GoogleCloud` package:

```bash
dotnet add package Anthropic.GoogleCloud
```

```csharp
using Anthropic.GoogleCloud;

var client = new AnthropicGoogleCloudClient();
```

The namespace matches the package name, and the class is `AnthropicGoogleCloudClient`. The client is in beta, and the latest release should be used. It picks up the project from `ANTHROPIC_GOOGLE_CLOUD_PROJECT` and the workspace ID from `ANTHROPIC_GOOGLE_CLOUD_WORKSPACE_ID`. The portal can also set `Project` and `WorkspaceId` on `GoogleCloudClientOptions`, which win over the environment.